**I'm new to plugins, so bear with me. The Equibles plugin seems to come with some instructions alongside the data connection. What are they for, and when are they supposed to be used?**

You are looking at the skill named "equibles," which is included in Equibles, the Claude marketplace plugin for stock research on live market data. Its description sets the timing in its opening words: "Load before the first Equibles MCP tool call in a conversation." The skill is therefore meant to be loaded ahead of any call to the Equibles tools, not partway through. The description also gives the reason, which is that the skill "holds the call budget, citation and card rules every Equibles answer needs." Those three sets of rules apply, by that wording, to all Equibles answers.